`cost_optimization/assets/policy_manual.md` is a sample data file in Anthropic's claude-cookbooks GitHub repository. It is written as the internal auto claims adjudication manual of Acme Insurance, a made-up company, under document ID CLM-ADJ-2024.3. The manual ends with Section 8, "Regulatory & Timeline Requirements," which includes a state-by-state table of claims deadlines with a default row for unlisted states, rules for managing the statutory clock, record retention periods and a procedure for handling written complaints. The deadlines, interest rates and retention periods there are sample content, not authoritative legal or regulatory guidance.